**If one model rejects my test with a retention-mode `ValidationException`, can I leave the Bedrock account at `none` while I wait to hear from Anthropic?**

No, revert it. When Amazon Bedrock returns a `ValidationException` about the retention mode for a test request after you set `none` for zero data retention (ZDR), you take two actions:

1. Set the account back to the mode it had before.
2. Contact your Anthropic account team.

The earlier mode is the one you noted before making the change. On the `bedrock-runtime` endpoint, this AWS CLI command shows the current mode, which is why you run it ahead of the switch:

```bash
aws bedrock get-account-data-retention --region us-east-1
```

These test requests go to models that the `bedrock-mantle` allowed-modes check didn't find.